A QA engineer starts Claude Code at the repository root and types `/` to find the accessibility checklist that a colleague stored in `apps/web/.claude/skills/`. It isn't in the menu, and typing its name does nothing.

This is expected for a nested skill, meaning a `SKILL.md` instruction folder in a `.claude/skills/` directory below the starting directory. Claude Code doesn't load such skills at startup. They load the first time Claude reads or edits a file in that subdirectory and then remain available until the session ends. Before that point they're absent from the `/` menu and can't be invoked by name. To load them sooner, on Claude Code v2.1.257 or later, she can run:

```text
/add-dir apps/web
```

While the sandbox is on, and until a restart after turning it off, working on files doesn't load nested skills; she should start Claude Code in the subdirectory or use `/cd`.